The elapsed-time clock is one of the tradeoff levers for agents on the Claude Platform. It pairs an instruction saying that time matters with a reading of how much time has passed, included on every request the agent receives. Its purpose is to shorten the agent's runs and lower its spend. It counts as a tradeoff and not a free saving, because the score can drop: Anthropic measured a 4.1-point lower average on DRACO research tasks with Claude Opus 5.5 at `medium` effort. Test the score on your own tasks before adopting it.